**Q: Where does the Anthropic Python SDK keep its shared error types? I need to know what to import.**

Import them from `anthropic.types`. The general types are `ErrorResponse`, `ErrorObject`, `ErrorType`, `ErrorDetails` and `APIErrorObject`.

The module also has types for categories of error: `AuthenticationError`, `InvalidRequestError`, `BillingError`, `GatewayTimeoutError`, `NotFoundError`, `OverloadedError`, `PermissionError` and `RateLimitError`. Each of these eight has a counterpart whose name ends in `ErrorObject`. For example, `RateLimitError` pairs with `RateLimitErrorObject`, and `NotFoundError` pairs with `NotFoundErrorObject`.

```python
from anthropic.types import (
    ErrorResponse,
    ErrorObject,
    ErrorType,
    ErrorDetails,
    APIErrorObject,
    RateLimitError,
    RateLimitErrorObject,
)
```